**Worked example: interpreting a Managed Agents session usage snapshot**

The beta Claude Managed Agents API reports a session's cumulative usage at a point in time through `BetaManagedAgentsSessionUsageSnapshot`. All seven of its fields are optional: `active_seconds`, `cache_creation`, `cache_read_input_tokens`, `input_tokens`, `list_cost`, `output_tokens` and `server_tool_use`.

Consider a hypothetical session with two threads. Thread A is in running status from second 0 to second 60. Thread B is in running status from second 30 to second 90. Nothing runs for the next 30 seconds, and then thread A runs again from second 120 to second 140.

Adding the running times of each thread gives 60 + 60 + 20 = 140 seconds, but `active_seconds` is not computed that way. It measures the cumulative time during which at least one thread was in running status, and it counts overlapping activity from concurrent threads once. The interval from 0 to 90 contributes 90 seconds, the gap contributes nothing, and the last interval contributes 20. The result is 110 seconds, and that is the duration on which the session's runtime cost is priced.

The remaining fields of the snapshot would be read as follows:

- `input_tokens` is the total of input tokens consumed across all turns, and `output_tokens` is the total generated across all turns.
- `cache_read_input_tokens` totals the tokens read from prompt cache.
- `cache_creation` reports tokens used to create prompt cache entries, broken down by cache TTL (time to live).
- `server_tool_use` accumulates server-executed tool usage across all turns.
- `list_cost`, a `BetaMonetaryAmount`, is the session's cumulative list cost across all turns, priced at public list rates.